When you shut everything down, the bucket steps come ahead of the account-level ones. A workspace has to be taken off its customer-owned bucket explicitly, in the Claude Console or with the Admin API, since canceling the subscription doesn't do it and deleting the project doesn't either. Complete the whole ordered procedure for stopping use of the bucket first. This sequencing applies to Enterprise Frontier Safeguards (EFS, in beta) on Claude Models on Google Cloud (Anthropic managed).